"FAQs on using Claude for Education at your university" is a Claude Help Center article written for the users of a university's Claude for Education account, including students, faculty, and others. Anthropic suggests that the account's Admins, Owners, and Primary Owners share it so that these users get started successfully.